Every quarter, the IT manager at a dental lab fills in a spreadsheet of the IAM roles in the lab's AWS account. The lab's order-tracking vendor builds on Claude Platform, the lab holds its own bucket, and the manager has been opening roles one at a time to copy their identifiers.

The Terraform setup file for an Enterprise Frontier Safeguards (EFS) customer-held Amazon S3 bucket already reports them. Applying it returns one ARN output per role, seven in all: `IngestRoleArn`, `ReadRoleArn`, `MaintenanceRoleArn`, `MediaErasureRoleArn`, `VerifyRoleArn`, `TranscriptsRoleArn` and `ReviewRoleArn`.

```hcl
output "VerifyRoleArn" {
  description = "The verifier role."
  value       = aws_iam_role.anthropic["verify"].arn
}
```

The description calls this one "the verifier role", though its key is `verify`. The values must come from the lab's own apply of the file in the **Connect storage** dialog box, the only file a customer runs. Anthropic's published copy is for review.